# Troubleshooting Managed Agents requests made with cURL

The checks below cover raw HTTP use of the Managed Agents beta, without an SDK.

**A request is not working and the headers are in doubt.** Compare them with the set of four that these calls send: `Content-Type: application/json`, `x-api-key` carrying the value of `$ANTHROPIC_API_KEY`, `anthropic-version: 2026-10-21`, and `anthropic-beta: managed-agents-2026-04-01`.

**The agent needs a particular host in a cloud environment with `limited` networking.** Look at where the host was listed when the environment was created through `POST /v1/environments`. The `allowed_hosts` array belongs inside `config.networking`:

```json
"networking": {
  "type": "limited",
  "allow_package_managers": true,
  "allow_mcp_servers": true,
  "allowed_hosts": ["api.example.com"]
}
```

**A tool call has stopped and is waiting.** Check the agent's toolset entry for this setting:

```json
"default_config": { "permission_policy": { "type": "auto" } }
```

A pause for approval is expected under the `auto` permission policy. If a person is following the run, the call is theirs to approve. If the run is unattended, respond with `deny`. Never clear pauses by sending `allow` to all of them.

**The trace link needs adjusting.** Session traces follow the pattern `https://platform.claude.com/workspaces/default/agents/sessions/<session_id>`, where the last part is an ID like `sesn_abc123`. The word `default` stands for the Default workspace. When the API key belongs to a different workspace, substitute that workspace's ID.